**Worked Example: Describing Coded Data in a Protocol**

Suppose a protocol writer is completing Section 10.1.3, Confidentiality and Privacy, of the FDA clinical protocol template from Anthropic's clinical-trial-protocol skill (anthropics/healthcare repository), and the trial will code its research data and samples.

The writer begins with the template's first suggested point, which is whether identifiers will be attached to data and samples or whether data will be coded or unlinked. The draft states that data is coded. That choice brings up a follow-on prompt: if additional information such as age, ethnicity, sex or diagnosis is available, the protocol discusses whether it might make specific individuals or families identifiable.

Coding also raises the matter of the "key" for the code. The writer explains how access to the key will be limited, describes the security measures (the template mentions a password-protected database or a locked drawer), and lists by name or position the persons who have access.

For the flow of data, the writer adapts the example text and replaces each `<specify name of Data Coordinating Center>` placeholder. The adapted wording keeps participants' contact information securely stored at each clinical site. Research data transmitted to the center omits contact and identifying information, and a unique study identification number identifies each participant in systems that are secured and password protected. When the study ends, databases are de-identified and archived, and records are kept securely for the period dictated by the reviewing Institutional Review Board (IRB), institutional policies or sponsor requirements.

Last, the writer considers the remaining suggested topics: when data or samples will be shared with other researchers, any plans to publish family pedigrees and how the chance of identifying specific families will be minimized, when personally identifiable information will be released to third parties, and additional protections such as a certificate of confidentiality.